Keeping Claude Code's fast mode on Claude Opus 4.6, instead of letting it use the current default, was once possible through an environment variable. That option is gone: fast mode is not supported on Opus 4.6 anymore, and Claude Code v2.1.160 removed the variable. A leftover line that sets it has no effect. Its name is `CLAUDE_CODE_OPUS_4_6_FAST_MODE_OVERRIDE`.